**Prompt injection precautions for Claude Cowork users**

The prompt injection precautions for Claude Cowork are four practices that users should follow, since the risk of these attacks is non-zero:

- Avoid giving Claude access to files that contain sensitive information.
- Monitor Claude for suspicious actions.
- Limit browser and web access to trusted sources.
- Report suspicious behavior immediately.

The first and third restrict what Claude can reach, while the second and fourth depend on the user's attention.